Model IDs for Claude Opus 5 depend on where the model is called:

| Platform | Model ID |
| :---- | :---- |
| Claude API | `claude-opus-5` |
| Microsoft Foundry | `claude-opus-5` |
| Claude Platform on AWS | `claude-opus-5` |
| Claude Models on Google Cloud (Google managed) | `claude-opus-5` |
| Claude Models on Google Cloud (Anthropic managed) | `claude-opus-5` |
| Amazon Bedrock | `anthropic.claude-opus-5` |
| Amazon Bedrock (bedrock-runtime) | `global.anthropic.claude-opus-5` |

Five platforms share one string, and the two Amazon Bedrock entries each have their own.